# Decision Guide: Extending the Linear × Claude Managed Agents Bridge

The Linear quickstart in the anthropics/claude-quickstarts repository connects Linear issues to a Claude Managed Agent. Its CLAUDE.md project file lists six extensions: a GitHub repo mount, MCP tools, outcomes, multiagent, a memory store, and custom tools. Claude is told to offer them only once the base bridge works and to ask which ones, if any, the user wants. Changes to the agent belong in `agents/linear-assistant.md`, and changes to the session belong in `src/agent.ts`. Four of the choices are described here.

**Should a repository be available inside the session container?** Mount it by adding a resource when the session is created, on `sessions.create`:

```
resources: [{type: "github_repository", ...}]
```

**Should the agent act as well as reply?** Choose MCP tools, such as Linear or GitHub MCP. This takes three pieces: `mcp_servers` and `mcp_toolset` in `agents/linear-assistant.md`, a `vaults/<name>.yaml` file for the credential, and `vault_ids` on the session. The `ant apply` command of the `ant` CLI manages vault files from ant 1.34.

**Should the work be graded against a rubric and iterated?** Choose Outcomes, a rubric-graded iterate loop. The bridge sends a `user.define_outcome` event where it would otherwise send `user.message`.

**Should a tool execute on the host side?** Choose custom tools, which rely on the event pair `agent.custom_tool_use` and `user.custom_tool_result`.